**How to edit a Claude artifact, by size of change**

A Claude artifact is work such as a doc, deck, design, sheet, whiteboard, dashboard or animation that stays open beside your chat. You and Claude both work on it, and the right method depends on how much has to change. Claude Sheets and Claude Whiteboards are in beta on paid plans, and dashboards (Claude Data) also need a paid plan.

**A word or a number: fix it yourself.**
- In a deck, doc or design, click into it and type, drag or resize.
- In a sheet, click the cell and type.
- On a whiteboard, rearrange what's there.
- In an animation, open Tweaks and retype the on-screen text. Tweaks saves as you go.
- In a dashboard, turn on editing, retype a title or caption, and then save.

**One part: leave a comment for Claude.**
1. Click Comment.
2. Click the spot you want changed.
3. Write the request.
4. Keep Send to Claude checked.

A doc works a little differently. Select the text, add a comment and mention @Claude.

**The whole artifact: ask in the conversation.** Requests such as "Restyle this in our design system" or "Cut this to five slides" affect everything, so they belong in the chat. If you have already edited a deck or design by hand, tell Claude what to keep when you ask for the rework, for example by adding "and keep the headline I rewrote on slide two."